**Standing up Claude apps gateway on Cloud Run from scratch with infrastructure-as-code**

A brand-new Cloud Run deployment of Claude apps gateway pulls its container image from Artifact Registry, and the infrastructure-as-code route orders its steps around that image. The Artifact Registry repo comes first, through a targeted apply. Building and pushing the image follows, and a full apply comes last. This greenfield sequence is what the `terraform/` directory of the Google Cloud reference assets (`examples/gateway/gcp` in `anthropics/claude-code` on GitHub) is written for. Being an example rather than a supported production artifact, it needs review before use in your environment.